**Q: How many actions does Claude get if I declare the computer toolset with zero configuration? And can I remove one?**

All of them. The computer toolset (`computer_toolset_20260801`), the Claude API's current form of computer use, groups 17 member tools such as `screenshot`, `left_click` and `type`. When the entry has no `configs` map, all 17 are on, and that count includes `zoom`.

To remove a member, add `configs` with the member's name as the key. This entry disables `zoom` and leaves the other members at their default, which is enabled:

```json
{
  "type": "computer_toolset_20260801",
  "configs": {"zoom": {"enabled": false}}
}
```

Your application executes whatever Claude requests, so compare the enabled members with the actions your code can perform.